Data Studio Skills - Automations.app is a plugin listed in the Claude marketplace. It is meant for building and auditing dashboards in Google Data Studio, the product formerly called Looker Studio. According to its listing, the plugin's skills cover GA4, Search Console, Google Sheets, BigQuery, calculated fields, blends, filters, and secure report sharing.